An account manager at a plastics molder gets an email: the buyer found cracked parts and wants a written explanation of the cause and the fix. He has Claude for Manufacturing installed but does not remember which of its skills handles this.

He does not have to remember, because the plugin's README says to describe what you need and the right skill picks it up. The root-cause-capa skill is meant to be used when someone says "why did this happen," "root cause," "write the 8D," "investigate this nonconformance," "CAPA," or "the customer wants a corrective action report." An 8D is the structured report of such an investigation, and CAPA stands for corrective and preventive action.

His request matches the last phrase, "the customer wants a corrective action report." The skill then proposes ranked candidate causes and drafts the 8D.